**Silence from the screen reader while editing a Claude doc**

If nothing is spoken as you type or move the cursor through text in Claude Docs, check where you opened the doc. The problem occurs in Claude Desktop and in Chrome 150, 151, and 152. Opening the doc in Safari, or in Chrome at version 153 or newer, avoids it. The screen reader affected by this current Claude Docs limitation is VoiceOver.